**Q: I author Agent Skills on Windows, so my links look like `reference\guide.md`, and some reference files link on to further files. Anything to fix before sharing?**

Two things. First, replace the backslashes: every file path in a Skill should use forward slashes, never Windows-style paths, so write `reference/guide.md`. Claude navigates the Skill directory like a filesystem, which makes the path format matter.

Second, flatten the chains. File references should be one level deep. In practice, `SKILL.md`, the Skill's main file, should point directly to each supporting file instead of leading to a file that leads to another. For example, have `SKILL.md` reference both `reference/finance.md` and `reference/sales.md` itself.